**Forgot to set a budget on a live Managed Agents session. Can I add one now, and will it halt everything at the cap?**

No to both. The `budget` has to be set when you create the session, because it can't be added later. Its amount is in cents, so "500" is $5.

In a Claude Managed Agents session with async tools, reaching the budget means that new calls don't run. Work that is already underway isn't necessarily cut off: open scripts and their open calls can continue, and a call that you allow still runs. The list cost can therefore pass the cap. Bear that in mind before you allow a waiting call on a session that has reached its budget.